Model support for on-demand compaction on Microsoft Foundry depends on who hosts the offering. On-demand compaction is a Messages API beta in which the application sends the `compaction` parameter and Claude returns a summary of the conversation in place of a reply. Microsoft Foundry (hosted on Anthropic) lists 17 models for it, while Microsoft Foundry (hosted on Azure) has the shorter list, with seven. Before relying on the feature with a given Claude model, confirm which of the two offerings the deployment belongs to.